**Confirming that a session's cap is gone**

Two signals show that a Claude Managed Agents (beta) session no longer has a spend ceiling: the returned session's `budget` prints as `None` in Python, and a `session.updated` event arrives with `budget` equal to `null`. Anything the cap had paused picks up again. The change is permanent for that session. It comes from a session update with a null budget, written `--budget null` on the CLI, `Budget = null` in C#, `budget: nil` in Ruby, `budget: null` in TypeScript, `"budget": null` in JSON, or in Python:

```python
client.beta.sessions.update(session.id, budget=None)
```